**My understanding is that Zoom Rivet is optional, and that the Zoom plugin for Claude is supposed to ask before building on it. Have I got that right?**

Yes, on both counts. The `rivet-sdk` skill in the partner-built Zoom plugin (anthropics/knowledge-work-plugins) recommends Zoom Rivet, a Node.js framework for Zoom integrations, for faster server-side scaffolding, but states that it is not mandatory. The skill instructs Claude to confirm your preference when planning starts, with this question: "Do you want Rivet SDK, or direct OAuth + REST without Rivet?" The alternative named in that question is working with Zoom OAuth and the REST API directly, without the framework.